# Runbook: reacting to responses from the transcript fetcher

This runbook is for whoever operates a job that downloads remote (cloud) session transcripts from the Compliance API. The endpoint is open to Claude Enterprise organizations only. Begin by reproducing the request by hand with the affected session's ID:

```bash
curl --fail-with-body -sS \
  "https://api.anthropic.com/v1/compliance/apps/sessions/remote/cse_01WpQrStUvXyZaBcDeFgHjK6/messages" \
  -H "x-api-key: $ANTHROPIC_COMPLIANCE_ACCESS_KEY" \
  -H "anthropic-version: 2026-10-21"
```

| What you see | What to check |
| --- | --- |
| 403 Forbidden | Whether the job holds an Admin API key (`sk-ant-admin01-...`), which this endpoint refuses. Use a Compliance Access Key with `read:compliance_user_data`. |
| 404 Not Found | Whether the session is `pending`, deleted, nonexistent, or in an organization outside what the key can read. |
| 400 Bad Request | Whether `tool_use_input_max_bytes` or `tool_result_max_bytes` is `0`. |
| Fewer messages than `limit` | Whether `next_page` is non-null. If so, more messages remain. |
| Newest message first | Whether the job sends `order=desc`. Without it, the oldest comes first. |

On the 400 case: those two parameters cap the bytes returned for each tool input and each tool result. Leaving them out gives 10,000 bytes, and `-1` gives the server maximum, roughly 1 MiB for each string.

On short pages: `limit` is 100 by default and cannot exceed 1,000, yet a response that reaches its size limit ends the page sooner. Send the `next_page` value as `page` and repeat until `next_page` is `null`.